Platform availability for Claude's computer use tool is marked stable on the Claude API, Amazon Bedrock, Amazon Bedrock (bedrock-runtime), Claude Platform on AWS, Claude Models on Google Cloud in both its Anthropic managed and Google managed forms, and Microsoft Foundry. The tool lets Claude take screenshots and work a mouse and keyboard. Claude Managed Agents is a separate matter, as computer use isn't currently available there.